`[{"type": "redacted"}]` is what a Claude Managed Agents (beta) client sees in place of advice when the advisor model is Claude Opus 5.6 (`claude-opus-5-6`). The advisor is the model that a session's primary thread consults mid-turn, and Claude Opus 5.6 is the default choice for the role. It is a redacted advisor, meaning its words are withheld from the client. The agent loses nothing, because it reads the advice server-side.